A scheduled Claude Managed Agents session can hang forever on a tool call that needs approval, because no client is watching its event stream. Such a call is marked `evaluated_permission: ask` and needs a `user.tool_confirmation` reply, which should be a denial when the user has supplied no rule. Two mechanisms cover the problem. A timer that lists the events of `running` sessions, replying once per call, handles async tools, where the webhook may never arrive. The other is a handler, registered by URL in Console, that lists the session's events upon the `session.status_idled` webhook.